Cancel, unlink, delete: these three actions, in that order, retire an old Claude account. The cancellation applies to people who pay for a Pro or Max plan. The unlinking frees the phone number so that it can verify a new account. The deletion permanently removes the old account, and its saved chats can no longer be opened. This sequence, paired with a new Claude account, is the route for using Claude with a different email address, because the current address can't be edited at this time.